`REVIEW.md` is the file where a maintainer can add a rule for Code Review, the managed service in which Claude reviews GitHub pull requests. It is the remedy for repetition: if the same kind of finding keeps coming back on your pull requests, ask a maintainer of the repository to add a rule to `REVIEW.md`.